**How many environments should I create for self-hosted Claude Managed Agents? One seems simplest, but the sandboxes execute code I don't trust.**

Consider more than one. The environment service key (`ANTHROPIC_ENVIRONMENT_KEY`) is scoped to a single environment's work queue, so in a shared environment one key reaches every session there. For untrusted code, think about provisioning a separate workspace and environment for each trust boundary, for example one per user. Each key then reaches only the sessions of its own boundary.

Self-hosted sandboxes are in beta, and cloud platforms differ: there the worker uses the platform's credentials instead of this key. On Claude Models on Google Cloud (Anthropic managed), the worker's IAM role covers every workspace in the project, so use a separate project for each untrusted workload.